**`CLAUDE_CODE_ENABLE_TASKS` in Claude Code and the TypeScript Agent SDK**

`CLAUDE_CODE_ENABLE_TASKS=0` switches which task-tracking tools Claude Code provides. With it set, Claude Code supplies `TodoWrite`. Without it, Claude Code supplies the four Task tools: `TaskCreate`, `TaskGet`, `TaskUpdate` and `TaskList`.

```bash
CLAUDE_CODE_ENABLE_TASKS=0
```

The choice applies wherever task-tracking tools are available. In Claude Code v2.1.268 and later (TypeScript Agent SDK v0.3.268 and later), that means Claude Opus 4.7, Claude Sonnet 4.6, Claude Haiku 4.5 and earlier models by default, and other models after opting in.